**Outcomes and prebuilt skills: is there a switch to enable them?**

*On our self-hosted Claude Managed Agents server, web tools had to be turned on first. I assume outcomes and the prebuilt skills work the same way. Which setting do I flip?*

These two are different: they aren't available on a self-hosted server, so each needs a substitute.

**Outcomes**, where a grader checks the work against a rubric: a `user.define_outcome` event gets a `400` error. Describe the task in a `user.message` event:

```python
{
    "type": "user.message",
    "content": [{"type": "text", "text": "List the files in the working directory."}],
}
```

**Prebuilt skills**, the ones used in the hosted Skills guide's examples: upload custom skills in their place. Keep each skill's files in one top-level folder, as in `my-skill/SKILL.md`.